**Searching for Reviewed attestations returns nothing**

*Query is `status = "reviewed"`. Zero hits, though I picked Reviewed on the Security posture page myself.*

Search for `completed`. Reviewed is a value for information-only controls, and the Compliance API's Activity Feed records it as `status` `completed` on the `org_security_control_attestation_updated` activity. The documented `status` values are `completed`, `accepted_risk`, and `control_failed`.

The activity does not say whether its control is automatic, manual, or information-only. A `completed` value alone therefore won't distinguish a Reviewed attestation from a Completed one. Narrow the query by the `control` identifier of the information-only control that you attested.